**`startup_failure_reason` and `CLAUDE_CODE_EMIT_STARTUP_TIMING`**

`startup_failure_reason` is a field that version 0.3.274 of the TypeScript Claude Agent SDK added to the error result a stream-json run writes before it exits on a known startup failure. `CLAUDE_CODE_EMIT_STARTUP_TIMING` came in the same release and is meant for stream-json hosts:

```
CLAUDE_CODE_EMIT_STARTUP_TIMING=1
```

With it set, the session's first `system/init` message carries `startup_timing`, the per-phase breakdown that cloud sessions were already emitting.